**How do I see which certificates are on one of my tunnels?**

*I have a tunnel set up through the Claude API and I've lost track of which certificates are attached to it. Is there a call that shows them?*

Yes. Send a `GET` request to `/v1/tunnels/{tunnel_id}/certificates`, the List Tunnel Certificates endpoint of the Claude API. It returns the certificates registered on the tunnel whose ID you put in the path.

The endpoint belongs to the Tunnels API, which is in research preview. Every request needs the header `anthropic-beta: mcp-tunnels-2026-06-22`, and the API may change without a deprecation period. Archived certificates are left out of the results unless you set the `include_archived` query parameter.